The `ServiceAccount` object is what the Claude API's Get Service Account endpoint (`GET /v1/organizations/service_accounts/{service_account_id}`) returns. It describes a named non-human identity in the caller's organization. An example 200 response has eleven fields:

```json
{
  "id": "svac_01SDCCSbTxrXDpWc1phhtcfK",
  "archived_at": "2019-12-27T18:11:19.117Z",
  "archived_by_actor_id": "archived_by_actor_id",
  "created_at": "2024-10-30T23:58:27.427722Z",
  "created_by_actor_id": "created_by_actor_id",
  "description": "description",
  "name": "ci-deploy-bot",
  "organization_role": "admin",
  "type": "service_account",
  "updated_at": "2024-10-30T23:58:27.427722Z",
  "updated_by_actor_id": "updated_by_actor_id"
}
```

Receiving it requires an OAuth access token with the `org:admin` scope, since Admin API keys are not accepted.